Public universities sit between the other two special applicant types in Anthropic's Enterprise Frontier Safeguards (beta) application. Like public bodies (government agencies, for example), they give a government web page that names them and can skip the finance figure and majority owner. Like private universities, they add an accreditation ID and can skip the registration number, which is a private university's only omission. Public bodies can skip registration details as a whole. A separate legal entity, or a government-owned or controlled lab, enterprise or fund, still gives its registration details.